**We run Claude Code Action through Bedrock. The bug form has a spot for saying which provider we use, doesn't it?**

Yes. The bug report template for anthropics/claude-code-action includes an "API Provider" section, which lists three options with a pair of brackets in front of each:

```
[ ] Anthropic First-Party API (default)
[ ] AWS Bedrock
[ ] GCP Vertex
```

Anthropic First-Party API is the one labeled as the default. For a Bedrock setup, AWS Bedrock is the matching option, and GCP Vertex is the third choice. The section sits in `.github/ISSUE_TEMPLATE/bug_report.md`, between the "Workflow yml file" and "Additional context" headings.